**Why the Chrome feature starts disabled for members after HIPAA is enabled**

Once a Claude Enterprise organization has enabled HIPAA, members find Claude's Chrome feature switched off until an Owner acts. Enabling it puts responsibility for the workforce's compliance with applicable legal obligations on the administrators who do so, and any data it sends to third parties stays outside Anthropic's Business Associate Agreement (BAA). The switch is in **Organization settings > Claude in Chrome**, named for the feature, Claude in Chrome.